**I run a small course business on Kajabi and just came across the Kajabi connector in the Claude marketplace. What can Claude actually do for me once it's hooked up?**

Quite a range of work, according to the connector's marketplace listing. On the product side, Claude can build courses and coaching products and manage offers. For email, it can draft broadcasts and sequences. For the site itself, it can publish blog posts and landing pages and update the site's theme content. Claude can also search contacts and products. The listing describes all of this as Claude managing a creator business directly inside Kajabi.